**Claude Code isn't reading all of a long build log. I changed `BASH_MAX_OUTPUT_LENGTH` and saw no difference. What am I missing?**

Check first whether the `bashOutputMaxChars` setting is set. When it is, Claude Code ignores `BASH_MAX_OUTPUT_LENGTH` entirely.

Otherwise, look at the number you chose. The variable controls the maximum number of characters of bash output that Claude Code reads back into a command's result. Its default is 30000 and its maximum is 150000, so it can't bring in more than that. With `bashOutputMaxChars` unset, this requests the largest allowed amount:

```bash
export BASH_MAX_OUTPUT_LENGTH="150000"
claude
```